When a SaaS product serves other Zoom users, acts on their behalf with their permission and needs access control for each user, the matching grant type is `authorization_code`. The app has to hold a Client ID and a Client Secret, plus a Redirect URI that matches the one in its marketplace app configuration. The partner-built Zoom plugin for Claude describes this flow in its OAuth guide under the name User Authorization OAuth, also written User OAuth.